**Q: I'm pretty new to Claude Code and figured my old session transcripts just stay on my laptop forever. A coworker said they get cleaned up. Who's right, and can the timing be changed?**

Your coworker is right. Claude Code has a retention period for local session data, meaning transcripts and other application files, and its default is 30 days. The setting that controls it is `cleanupPeriodDays`. This example shortens retention to seven days:

```json
{
  "cleanupPeriodDays": 7
}
```

An administrator can put this key in managed settings, the organization-wide configuration that comes from the Claude Enterprise admin console or from a `managed-settings.json` file deployed by IT. When the value is set there, your own user or project settings cannot override it.